**Adding one more agent to a delegation list**

A developer whose agent delegates to two other agents and who sends a list with only a third will end up with just that third agent. Lists are not appended to in Claude Managed Agents (beta), even when both the stored `multiagent` block and the update are `multiagent_20261001` and other settings merge. To keep the first two, include all three in `predefined_agents`. Changing a setting's `type`, as with `{"type": "disabled"}`, overwrites in a similar way: the old setting is gone and unsent fields get default values.